Late in the evening, an editor spots that the written report gives one price target while the spreadsheet attached to it shows another. The initiating-coverage skill in the equity-research plugin of Anthropic's anthropics/financial-services repository treats this as a critical failure. Its quality checklist states: "Numbers must match EXACTLY between DOCX and XLS", meaning the Word initiation report and the Excel financial model. Six things must agree across both files: revenue numbers, EPS (earnings per share) numbers, margin percentages, valuation numbers, the price target, and all projected years. The verification method the checklist gives is a spot check of 10-15 key numbers between the DOCX report and the XLS model. The editor would reconcile the price target and then compare figures from the other categories.